**Q: I'm new to the Anthropic Terraform provider. Where do I look to find out whether a Claude model can do thinking at all?**

Use the `anthropic_models` data source, which returns a list of models in `items`. Each model has a `capabilities.thinking` object with two read-only attributes. `supported` is a Boolean that says whether the model supports the thinking capability, and `types` describes the supported thinking type configurations. Check `supported` for the yes-or-no answer, then look inside `types` when you need to know which kind of thinking setting the model accepts.

```hcl
data "anthropic_models" "all" {}

output "thinking_models" {
  value = [for m in data.anthropic_models.all.items : m.id if m.capabilities.thinking.supported]
}
```

The provider is in public beta, so breaking changes may require updates to your configuration.